**The greenhouse controller that was told to act**

Every fifteen minutes, a greenhouse controller asks Claude, through the Messages API, to adjust vents or irrigation. The developer wants a tool call on each cycle and never a plain text reply, so the request forces tool use. A slow soil analysis was recently added as an async tool, along with the wait tool that Claude calls to wait on a running call. Now some cycles produce a wait call and no adjustment.

Forcing tool use is supported with async tools wherever the model and the thinking setting allow forced tool use, so the developer checks both first. A forced choice can also pick the wait tool. The controller's loop should therefore look at which tool was called, and handle a wait call as its own case, separate from a vent or irrigation command.